**`/plugin marketplace add` and the clone protocol**

The address passed to Claude Code's `/plugin marketplace add` determines whether the marketplace is cloned over SSH or HTTPS:

- `git@host:path.git` clones over SSH.
- `https://example.com/repo.git` clones over HTTPS.
- GitHub `owner/repo` shorthand triggers a probe, `ssh -T git@github.com`. A successful probe leads to an SSH clone. When the probe fails, or the SSH clone fails afterward, Claude Code usually clones over HTTPS.

A marketplace operator picks the protocol by choosing which form to send to users.